**Route limit of the Claude Enterprise MCP tunnel client**

The tunnel client in a Claude Enterprise MCP tunnel can't connect when it has more than 100 routes. A route is a name mapped to a server's internal URL. Exceeding the limit affects more than the newest entry: none of that client's routes work. Count the existing routes before adding another MCP server, and keep the total at 100 or fewer.